A spending cap one hundred times smaller than intended is the result of typing a dollar figure where cents are expected. Claude Managed Agents (beta) counts a session budget in cents. A Rust developer who wants to allow $25.00 and writes `"25"` has allowed $0.25. In the Anthropic Rust SDK, the figure goes into the `amount` method of `BetaMonetaryAmount::builder()`:

```rust
use anthropic::types::beta::{BetaCurrency, BetaMonetaryAmount};

// "25" would be $0.25; "2500" is $25.00
let cap = BetaMonetaryAmount::builder()
    .amount("2500")
    .currency(BetaCurrency::Usd)
    .build();
```